The Tunnels API in the Claude API, whose paths begin with `/v1/tunnels`, supersedes the Admin API endpoints at `/v1/organizations/tunnels`. The older Admin API endpoints remain available during a migration window. The replacement is itself in research preview: it requires the `anthropic-beta: mcp-tunnels-2026-06-22` header and may change without a deprecation period. One of its endpoints is `GET /v1/tunnels/{tunnel_id}/certificates`, which lists a tunnel's certificates.